The handler responds correctly, the presigned links look fine, and yet the skills never appear in the Claude for Office add-in. A cloud engineer debugging this has set CORS headers on her bootstrap endpoint, the service returning per-user JSON to the add-in, but not on the storage bucket that holds the skill files.

That is the gap. The add-in is a browser, and every fetch happens browser-side from inside the Office taskpane, including each `skills[].url` and `mcp_servers[].url`. The claude-for-msft-365-install plugin's bootstrap command therefore requires CORS on every URL the handler returns, not just on the handler. Each response needs this header:

```
Access-Control-Allow-Origin: https://pivot.claude.ai
```

Without it the browser blocks the response even though the server returns 200. Her fix is a CORS configuration on the bucket serving the presigned skill URLs.